Sofia writes Claude Code workflow scripts for a logistics firm that uses Foundry. Her script assembles each prompt from shipment data and passes it to `agent()`, the call through which a workflow script gives a prompt to a subagent (a helper agent). No person typed those prompts, and she wants them recognized as generated text.

Claude Code 2.1.277 (September 18, 2026) addressed this on Bedrock, Vertex and Foundry. Computed `agent()` prompts from workflow scripts began reaching the subagent framed as script-authored text. With that framing, the safety classifier does not read them as coming from the user.

The change covered computed prompts, meaning ones the script builds, and it was reported for those three platforms. Sofia can run `claude --version` on the machines that run her workflows to confirm they are on 2.1.277 or later.